Owen builds a research helper for a local history society on the Claude Messages API. Links reach the conversation from members' messages, from his own archive lookup tool and from web searches. He wants to decide which of those links the model may open.

The `web_fetch_20250910` tool has an optional `url_sources` object that controls which sources contribute to the set of URLs the tool may fetch. If `url_sources` is omitted, every source contributes. Its keys are `client_tool_results`, `server_tool_results` and `user_input`, the last covering URLs in user messages. To stop his client tools' results from adding fetchable URLs, Owen writes:

```json
{
  "type": "web_fetch_20250910",
  "name": "web_fetch",
  "url_sources": {"client_tool_results": {"type": "none"}}
}
```

Should he later want all links to count again, he can drop `url_sources` from the entry.